One header stays constant while credentials and base URLs change from platform to platform. A tool may list Safety Cases with a Console Admin API key on Claude Platform, with AWS credentials on Claude Platform on AWS, or with Google Cloud credentials on Claude Models on Google Cloud (Anthropic managed). In all three setups, every call it makes to the Safety Cases API, which is in beta, carries `anthropic-version`.